A marine supply dealer notices that only a few anchor kits remain and wonders whether to top them up, although none has sold in over a month. The inventory-planner skill in Anthropic's small-business plugin tells Claude not to recommend reordering a zero-velocity item, meaning one with no units sold in 28 days. Its wording is "No sales means stop buying, not buy more." The kits would be reported as a slow mover with the cash tied up in them. If they fall inside a season the owner has named, they go on a dated watch list instead of the clear-out list.

A second rule shapes how the dealer sees every number: Claude does not report units without dollars, because the owner thinks in cash. The anchor kits appear with their dollar value, and each recommended order shows its cost.